A florist's online shop runs on Node, and its developer wants Claude Opus 4.6 to write card messages through the shop's AWS account, with requests going wherever capacity is free during holiday rushes. Anthropic's TypeScript package for Amazon Bedrock, `@anthropic-ai/bedrock-sdk`, handles this, and the `global.` prefix on the base model ID selects the global endpoint's dynamic routing.

```typescript
import AnthropicBedrock from "@anthropic-ai/bedrock-sdk";

const client = new AnthropicBedrock({
  awsRegion: "us-west-2"
});

const message = await client.messages.create({
  model: "global.anthropic.claude-opus-4-6-v1",
  max_tokens: 256,
  messages: [{ role: "user", content: "Write a two-line card for a bouquet of tulips." }]
});
```

Install it with `npm install @anthropic-ai/bedrock-sdk@0` and pin that version. The latest SDK sends API version `2026-10-21` by default. Models numbered 4.6 or lower, Opus 4.6 included, don't support that version on Bedrock, and requests that send it can return a 400 error.